**Budget pause or interrupt: a side-by-side comparison**

Two things can leave a dynamic workflow run idle in a Claude Managed Agents session (beta, header `managed-agents-2026-04-01`). A workflow run is multi-phase work that the agent spreads over many threads. One cause is the session reaching its budget, and the other is a `user.interrupt` from your client. Neither ends a run.

| | Budget reached | Your interrupt |
|---|---|---|
| Effect on open runs | Every one pauses and stays open | They might pause or keep running |
| Event | `workflow_run.status_idle` for each run not already idle | Events might not show which happened |
| How to resume | Raise or remove the budget | Send a `user.message` asking the agent to resume; don't rely on a budget change |

After a budget change, each run that the budget paused gets `workflow_run.status_running`, including a run with no thread at work. The session returns to `running` unless a call waits on your client.

The idle event carries no reason, so the cause has to be read elsewhere. A session `stop_reason` of `budget_reached` points to the budget. While the session reports `requires_action` instead, look for a `session.thread_status_idle` with `stop_reason` `budget_reached` from one of its threads, or compare `usage.list_cost` with the budget.

The two causes can overlap. An interrupt sent during a budget pause ends no run and produces no second `workflow_run.status_idle`, since the runs are paused already.

Pausing is not a safe way to park work. The run's lifetime might keep passing, and a run left paused can end with `timeout_error`. In that case `workflow_run.status_ended` arrives with no `status_running` before it, and it marks the end of the pause as well.